Earlier conversation can reach a new agentic turn in two forms, and today they are counted differently. When a server-side compaction at the start of the turn summarizes it, those pre-turn tokens are left out of the budget carried across that compaction. When the history simply stays in the context, it continues to count. This distinction governs how prior turns affect a task budget, the advisory token allowance offered in beta by the Claude API under the header `task-budgets-2026-03-13`.